`client.beta().organization().workspaces().service_accounts()` is the Anthropic Rust SDK's beta resource for the service accounts in a workspace. Its `add(ServiceAccountAddParams)` method puts a service account in the workspace by calling `POST /v1/organizations/workspaces/{workspace_id}/service_accounts`, and awaiting it returns `BetaServiceAccountWorkspaceMember`. Its `list(ServiceAccountListParams)` method sends `GET` to the same path and returns `Page<BetaServiceAccountWorkspaceMember>`.

```rust
// add_params: ServiceAccountAddParams -> BetaServiceAccountWorkspaceMember
client.beta().organization().workspaces().service_accounts().add(add_params).await
```